`hold_reason` records why a connection is on hold in the Linked billing token refresh pattern (Claude Platform OAuth, beta). A connection ties a customer's Claude organization to one of your user profiles, and its `on_hold` flag means the refresh token might have been used. When a suspension ends, clear the flag only where the reason is `invalid_grant`. TypeScript, Java and PHP spell the fields `onHold` and `holdReason`, while C# and Go use `OnHold` and `HoldReason`. In Python they are declared as:

```python
on_hold: bool = False
hold_reason: str | None = None  # "lost" or "invalid_grant"
```